"Enterprise Readiness: A CISO's Guide to Deploying Claude," an on-demand Anthropic webinar, lists how to choose a deployment model among the things viewers will learn. Two options are compared: using Claude directly from Anthropic, and using Claude through the organization's cloud provider. The webinar covers the trade-offs between them and how each one affects data handling, identity, and which controls the organization owns.